A production planner finds output booked against a job number that he cannot locate anywhere in the ERP. The data-consolidate skill in Anthropic's Claude for Manufacturing plugin calls this Class 1, an orphan record: a record references a key that does not exist on the other side at all. In the skill's example, a production record reports output against production work order `WO-88213`, and no such work order exists in NetSuite. The class is detected when the key is well-formed and no rung of the normalization ladder (the steps that test whether a cleaned-up key matches) produces a match. For such a record there are three very different explanations: somebody ran an unauthorized job, the work order was deleted after the fact, or the two exports are from different dates.